`aws-external-anthropic:ArchiveWorkspace` is the last of five actions in the IAM policy that equips a CI/CD role to manage workspaces on Claude Platform on AWS. The other four create, get, list and update workspaces. All five sit in a single Allow statement on the wildcard resource, and none of them lets the role run inference.

```json
{
  "Version": "2012-10-17",
  "Statement": [
    {
      "Effect": "Allow",
      "Action": [
        "aws-external-anthropic:CreateWorkspace",
        "aws-external-anthropic:GetWorkspace",
        "aws-external-anthropic:ListWorkspaces",
        "aws-external-anthropic:UpdateWorkspace",
        "aws-external-anthropic:ArchiveWorkspace"
      ],
      "Resource": "*"
    }
  ]
}
```